**Questions about memory versions in Claude Managed Agents**

Memory stores, a beta feature of Claude Managed Agents, let an agent carry information from one session to the next. Each entry in a store is a memory, and the store also keeps a history of changes to those entries.

*What gets recorded when a memory changes?*
Each mutation produces a memory version, an immutable record whose ID looks like `memver_...`. The version endpoints serve three jobs: auditing who changed what and when, inspecting or restoring an earlier snapshot, and scrubbing sensitive content from history with redact.

*Can I see an older state by retrieving the memory itself?*
No. `GET /v1/memory_stores/{memory_store_id}/memories/{memory_id}` always answers with the latest version. Earlier states come from the version endpoints, which expose whatever history is still retained.

*Who owns a version, the memory or the store?*
The store does. That ownership is why the audit trail includes memories that no longer exist: removing a memory leaves its versions where they are.

*How long does a version last?*
Retention runs for 30 days from the moment the version is written. Live memories get an exception, because their recent versions are kept regardless of age. A memory that is rarely edited might therefore still have versions older than 30 days.

*Does that exception help with deleted memories?*
The exception is defined for live memories. For a deleted memory, plan around the 30-day period.

*What if my team wants a year of history?*
Export the versions through the API and keep the copies yourself. Past versions might be deleted once 30 days have gone by, so run the export before they reach that age.